A training manager is deciding whether a PowerPoint plugin is worth proposing to her team, and she wants the exact names of its slide-drafting tools for her comparison sheet.

The auxi plugin in the Claude marketplace lets Claude work in an open PowerPoint presentation through the auxi add-in, including drafting new slides with Darwin. Its listed tools include ten whose names begin with `darwin_`:

- `darwin_add_slides`
- `darwin_fill_slides`
- `darwin_generate_slides`
- `darwin_image_to_slide`
- `darwin_pdf_to_powerpoint`
- `darwin_rebrand`
- `darwin_resize`
- `darwin_sanitise`
- `darwin_summarise`
- `darwin_translate`

Two use British spelling, `darwin_sanitise` and `darwin_summarise`, which she should copy exactly. Her team would need an active auxi license and PowerPoint with the auxi add-in installed, running and signed in, with a presentation open.